A two-turn conversation on a server-side message thread (beta) takes three calls in the Anthropic Python SDK: one that configures the thread and one per user message. Configuration happens in `client.beta.messages.thread()`, and each user message goes through `thread.send()`. When the tool loop should run over that conversation, the method to call is `thread.tool_runner()`.

```python
from anthropic import Anthropic

client = Anthropic()

thread = client.beta.messages.thread(
    model="claude-sonnet-5-6",
    max_tokens=1024,
    system="You are a geography tutor.",
)
thread.send({"role": "user", "content": "Name three rivers."})
thread.send({"role": "user", "content": "Which one is longest?"})
```